**Q: Am I right that a proposed adjudicate-time check in the fraud-detection skill gets tied to one of the existing detectors?**

Yes. An adjudicate-time check is the markdown-based proposal that the anthropics/healthcare fraud-detection skill uses for a recurring pattern that needs judgment. For each one, `proposed-detectors.md` lists three things. It describes the pattern, it names which existing detector the check sharpens, and it gives the check text to write to `checks/<slug>.md`. The detectors named as candidates for sharpening are D2, D4, D7 and D13, four of the skill's 22. The `checks/` directory is the one read by the skill's adjudicate and synthesize prompts.